**The iterative prompt engineering cycle**

The iterative prompt engineering cycle taught in Claude Academy's "Claude with Amazon Bedrock" course consists of five steps:

1. Set a goal.
2. Write an initial prompt.
3. Evaluate the prompt.
4. Apply a prompt engineering technique.
5. Re-evaluate to verify better performance.

Steps 4 and 5 repeat as you refine the prompt, so each new technique is followed by another evaluation.